**Q: Is it true that Boris Cherny now spends less time on implementation and more on prototyping?**

Yes, that matches what he said. Cherny, the creator of Claude Code at Anthropic, described "this big shift from implementation time" during his Office Hours interview with Spotify's Niklas Gustavsson. The reason he gave is that Claude Code does the implementation in the background while he does other things. Three activities have filled that time: thinking about what's next, talking to customers, and prototyping. The amount of prototyping surprised him, and he called it "much more prototyping than I expected." Some of it is for external products and some is for internal automations. When Cherny asked how the change had worked for him, Gustavsson said it had been similar.